**Security analysis: where an `environment_variable` secret can travel in Claude Managed Agents**

A vault in Claude Managed Agents holds an end user's credentials, and the `environment_variable` type serves CLIs, SDKs and direct API calls that read a key from the environment. The analysis below follows the secret through three boundaries.

**Inside the sandbox.** The variable contains an opaque placeholder instead of the key. The true value is substituted at egress, as the agent's outbound request leaves, so the agent has no view of it. The mechanism works for clients that place the secret verbatim in the request.

**At substitution.** The credential's `networking` object decides which hosts receive the real value. With `"type": "limited"`, only hosts in `allowed_hosts` qualify. With `"type": "unrestricted"`, intended for callers whose domains cannot be enumerated ahead of time, there is no such list. Limiting is strongly recommended, because it keeps the key from ever being shared with an unauthorized host.

**At the network edge.** The credential's list grants no connectivity. It governs which requests use the secret, while the environment's own networking governs which domains the agent can reach. A secret-substituted request succeeds only if both levels include the domain, either through `unrestricted` networking or an explicit `allowed_hosts` entry.

**Deployment limits.** Self-hosted sandboxes do not support `environment_variable` credentials yet. A team in that position can reproduce the behavior by running its own proxy that exchanges placeholders for real secrets at egress.

**Feature status.** Vaults are beta (header `managed-agents-2026-04-01`) on the Claude API, Claude Platform on AWS, and Claude Models on Google Cloud (Anthropic managed). Zero data retention (ZDR) does not apply, apart from self-hosted Managed Agents under Legacy ZDR, and session transcripts last until you delete them.